The agenda-item template in the board-minutes skill (corporate-legal plugin, Anthropic's claude-for-legal repository) gives each item its own section. Under the title it names who presented, reported on or led a discussion of the topic, followed by a discussion summary. If a resolution follows, the template continues:

```
Upon motion duly made and seconded, the following resolution was adopted [by unanimous vote / by a vote of N for, N against, N abstaining]:
```

The resolution text comes after that line, written in house language, meaning the wording of the user's own minutes format.